The Code of Conduct of the GitHub repository anthropics/claude-tag-plugins is kept in the file `CODE_OF_CONDUCT.md`. Its text is adapted from version 2.0 of the Contributor Covenant, available at https://www.contributor-covenant.org/version/2/0/code_of_conduct.html. One part has a second origin. The Community Impact Guidelines, which community leaders follow when determining the consequences of a violation, were inspired by Mozilla's code of conduct enforcement ladder. The repository itself holds plugins for @claude that connect the agent to common SaaS services.